**Plugin and `.mcp.json` servers alongside `options.mcpServers`**

A Model Context Protocol (MCP) server that comes from a plugin or from a settings file such as `.mcp.json` can hold the first turn of a Claude Agent SDK session for up to `MCP_TIMEOUT`, 30 seconds by default. This happens when `options.mcpServers` contains a stdio, HTTP, or SSE server. The rule covers servers that have no cached tool list and don't provide the `permissionPromptToolName` tool, since those two cases have their own rules.